"It got there on the second go, so mark it green," says the product lead of a Claude-powered lumber-estimating tool. In the eval, one deck-framing case failed its grade, the runner ran it again, and the second output passed.

The default for a Claude app eval is strict per-attempt scoring, and under it this case is a fail. A pass that arrived only on retry doesn't count as a pass. The team that owns the eval may decide otherwise, but that has to be a deliberate choice about the runner's case-retry rules. Cost accounting doesn't change with that decision: both attempts at the deck-framing case, the failed one and the passing one, are counted in the run's cost.